**Who encrypts Sealed Safety Data, and in what order?**

*Q: Quick one. Claude Platform, our own bucket, our own key on the workspace. For Sealed Safety Data, does encryption happen at Anthropic or in our storage service?*

Both, in that order. Before anything is written to your customer-owned bucket, Anthropic encrypts the Sealed Safety Data content under your customer-managed key, which is the key in your key management service that's attached to the workspace. Your storage service then encrypts the stored object a second time with the bucket's key. Once the customer-managed key stops working, Anthropic can't decrypt that stored content, regardless of the state of the bucket's key. This two-layer treatment is specific to Sealed Safety Data. Transcripts and Safety Cases in the bucket are encrypted by the bucket's key alone.